On the Claude Enterprise migration date, Anthropic converts all Standard and Premium seats in the org to Claude Enterprise seats, and three things are affected. Seat type labels switch from Standard or Premium to Claude Enterprise. Billing line items begin using the new Claude Enterprise seat name. For organizations that provision users through SCIM, the group mapping labels may need updating.